**Q: A friend told me the Founder stage at Code with Claude: Extended Tokyo had only outside speakers, with nobody from Anthropic. Did I hear that correctly?**

That account is wrong. The Founder stage schedule for 11 June 2026 included "Rewriting Bun in Rust" by Jarred Sumner of Anthropic. Outside organizations were listed too. "Building AI-native across industries with NTT, Mizuho and Mercari" had speakers from those three companies. Tsukumo Labs Inc. was down for "The last mile is the spec," and primeNumber Inc. for "Code less, query more with sub-agents and data." The Tsukumo Labs and primeNumber sessions were both marked as presented in Japanese.